**When a valid image still isn't shown as an MCP App's icon**

A tool titled with the word "Claude" or "Anthropic" keeps Claude from displaying the developer's own icon for an MCP App, and so does a custom connector named with either word. The listing status matters too. A connector qualifies when its listing is Verified, and a custom connector qualifies when no directory listing matches its address. These are the names and connector conditions among the requirements for declared icons.